**Q: How do I check that my settings work before committing them? I'm using a credentials file with Claude Models on Google Cloud (Anthropic managed) in Claude Desktop on 3P, and a colleague uses gcloud.**

Both of you follow the same steps, and so does anyone using a helper script. In the configuration window (**Developer > Configure Third-Party Inference…**), click **Test connection**. Once the test passes, click **Apply Changes** and then **Save & Restart** to put the configuration into effect.

This covers gcloud sign-in, credentials files and helper scripts. In-app Google sign-in is the exception, since the test button can't check it; there you restart, sign in and confirm by getting a reply to a message.